If the operating system's Microsoft Entra broker is absent or reports a fault, Claude Desktop on 3P can carry the sign-in on in the system browser. Preparation has two parts: redirect URIs registered for both the broker flow and the browser flow, and no value in `resource`. The browser route may still be refused by a Conditional Access policy that checks the device, and once a fallback happens the app keeps any refresh token the provider returns. With `inferenceIdpAuthFlow` set to `broker`, the boolean in `inferenceIdpOidc` (version 2.7032.0 and later) that enables this is `browserFallback`.